A go/no-go checklist is due from the developer of a golf resort's tee-time tools before an administrator retires a trust entry. For revoking a certificate authority (CA) on a Claude Enterprise MCP tunnel, two boxes must both be ticked:

1. No CA replacement is under way. One that stopped at the limit of two CAs doesn't count.
2. Each install passes a tool call test on the CA that stays.

An install whose CA is revoked or expired, or that serves no requests, is excused from the test. Its CA still remains on your list of CAs in use, which an Owner or Primary Owner compares with **Certificates**.

Requests fail immediately on any install that uses a revoked CA. If this is a research preview tunnel, the procedure applies only on release 3.0.0 or later.